An engineering manager on a seat-based Enterprise plan capped a contractor's extra Claude spending, then saw a total slightly above the cap. He suspects a billing error.

It is expected behavior. Spend limits on usage credits, on both Team and seat-based Enterprise plans, can be overshot by a small amount because of the order of the checks. Before a message or request is allowed through, the system confirms that the member is still within the limit. Token consumption is calculated only after that request has been processed. A request that starts just under the cap can therefore finish above it. From then on, every further request is blocked, so the overrun comes from that one request. The manager should treat the cap as a close bound and not an exact figure.